**We want to keep handing out a plain `marketplace.json` URL. How should the entries look so installs actually work?**

Point each entry at something Claude Code can fetch by itself. When a plugin marketplace is added by URL, Claude Code downloads just the `marketplace.json` file, so a relative `source` such as `./plugins/my-plugin` has nothing to resolve against. A GitHub repository works as a source:

```json
{ "name": "my-plugin", "source": { "source": "github", "repo": "owner/repo" } }
```

Here the outer `source` is an object whose own `source` field is `github`, and `repo` is the `owner/repo` holding the plugin. Make this change for every entry that uses a relative path, since any left over will still fail to install.